# Reference: The Five Parts of a Teaser Page

The `teaser` skill in the Investment Banking plugin of Anthropic's anthropics/financial-services repository prescribes one professionally formatted page for an anonymous sell-side company teaser. The page has five parts.

**Header.** It carries a deal code name such as "Project [Name]", a sector descriptor such as "Leading Specialty Industrial Services Platform", and the line "Confidential — For Discussion Purposes Only".

**Company Description (2-3 sentences).** This part says what the company does without naming it, states its market position with phrasing like "a leading provider of..." or "a top-3 player in...", and gives geography at region level, not city level.

**Investment Highlights (4-6 bullet points).** The topics are market leadership or positioning; revenue quality, meaning recurring percentage, retention and diversification; growth profile and trajectory; margin profile and expansion opportunity; management team strength; and strategic value or synergy potential.

**Financial Summary (table or key metrics).** The template uses placeholders, where CAGR is compound annual growth rate and EBITDA is earnings before interest, taxes, depreciation and amortization:

| Metric | Value |
|---|---|
| Revenue | $XXM |
| Revenue Growth | XX% CAGR |
| EBITDA | $XXM |
| EBITDA Margin | XX% |
| Employees | XXX |

**Transaction Overview (2-3 sentences).** The closing part states what is being offered, which may be a 100% sale, a majority stake or growth equity. It also gives the indicative timeline and contact information for expressions of interest.